**The print shop's order screen stays blank**

Customers of a print shop describe a job in a chat window, and a Claude Managed Agents session prices it with a custom Go tool. The developer started only the SDK helper created by `client.Beta.Sessions.Events.NewToolRunner`. The chat window shows no replies, and any call that needs staff approval sits unanswered.

That helper, the session tool runner, covers running allowed custom tool calls, sending results and reconnecting. Two things fall outside its job: sending tool confirmations and showing the agent's messages. The application has to write an event loop for those and run it alongside the runner.

```go
runCtx, stop := context.WithCancel(ctx)
go func() {
    defer stop()
    followSession(runCtx) // written by you
}()
```

Here `followSession` reads `StreamEvents`, displays agent messages and answers paused calls with an `OfUserToolConfirmation` event. The same `runCtx` goes to the runner, which should come from the latest SDK.